Having run `pip install "anthropic[aiohttp]"` to speed up a restaurant review summarizer, a developer looks at her asynchronous code and realizes nothing in it mentions the new HTTP library. She needs the line that tells the client to use it.

In the Anthropic Python SDK, the backend is chosen with the `http_client` argument. `DefaultAioHttpClient`, imported from `anthropic`, selects `aiohttp` in place of the default `httpx2`. The `AsyncAnthropic` client is opened as an `async with` context manager, and the awaited request goes inside that block.

```python
import os
import asyncio
from anthropic import AsyncAnthropic, DefaultAioHttpClient


async def main() -> None:
    async with AsyncAnthropic(
        api_key=os.environ.get("ANTHROPIC_API_KEY"),
        http_client=DefaultAioHttpClient(),
    ) as client:
        message = await client.messages.create(
            max_tokens=1024,
            messages=[{"role": "user", "content": "Summarize: great pasta, slow service."}],
            model="claude-opus-5-6",
        )
        print(message.content)


asyncio.run(main())
```